**`client.beta.files.upload`, `list` and `delete`**

`client.beta.files` is the beta Files resource of the Anthropic TypeScript SDK. `upload` sends POST /v1/files and returns `BetaFileMetadata`. `list` sends GET /v1/files and returns `BetaFileMetadataPageCursor`. `delete` sends DELETE /v1/files/{file_id} and returns `BetaDeletedFile`. Of these three, only `delete` takes a `fileID` before the object of request parameters. In the code, `client` is the SDK client and `params` stands in for the parameters.

```ts
client.beta.files.upload({ ...params });         // -> BetaFileMetadata
client.beta.files.list({ ...params });           // -> BetaFileMetadataPageCursor
client.beta.files.delete(fileID, { ...params }); // -> BetaDeletedFile
```